# One Run of `/apollo:prospect`, Step by Step

A run of the prospect skill in Apollo's partner-built plugin for Claude Code and Cowork follows seven steps, starting from a user's description of an ideal customer profile (ICP).

**Step 1, parse the ICP.** The description is turned into structured company and person filters.

**Step 2, search for companies.** The company filters produce a list of candidate organizations.

**Step 3, enrich the top companies.** The domains of the top 10 results go to `mcp__claude_ai_Apollo_MCP__apollo_organizations_bulk_enrich`. Revenue, funding, headcount and other firmographic details come back and help rank the companies.

**Step 4, find decision makers.** A people search looks for matching titles at the enriched companies.

**Step 5, enrich the top leads.** This step opens with a credit warning: "Tell the user exactly how many credits will be consumed before proceeding." Claude is then to call `mcp__claude_ai_Apollo_MCP__apollo_people_bulk_match` with each person's `first_name`, `last_name` and `domain`, and with `reveal_personal_emails` set to `true`. One call covers no more than 10 leads, so a list of 25 would be batched into three calls.

**Step 6, present the lead table.** The leads appear in ranked order.

**Step 7, offer next actions.** The user can save every lead to Apollo through `mcp__claude_ai_Apollo_MCP__apollo_contacts_create` with `run_dedupe: true`, send them into an outreach sequence through the sequence-load flow, examine a listed company with `/apollo:company-intel`, adjust the filters and re-run the search, or export the list as a CSV-style table for copy-paste.